**Claude Code, claude.ai, and Claude Managed Agents: no prefix check work**

Claude Code, claude.ai, and Claude Managed Agents each manage conversation history, and a developer whose history is kept by one of them has nothing to change for the prefix check. That check is Claude Platform's test that `system`, `tools`, and earlier messages haven't changed ahead of thinking blocks returned to the model. The same exemption covers an application that calls no model with preserved thinking, the group of models (Claude Opus 5.6 and Claude Sonnet 5.5 are two) that runs the check.